Nadia is debugging a recipe assistant. Spans from Claude reach her collector, but she can't find the prompts or responses in them, although she registered the collector with only its address and workspaces.

That is the default for a telemetry destination, the OpenTelemetry endpoint created with the Claude API's beta `POST /v1/organizations/telemetry_destinations`. Inside the `traces` settings, `content_mode` controls what the exported spans contain, and it defaults to `metadata_only` on create. The `content` mode is the one where content (model prompts and responses, and tool inputs and outputs) comes into play. Sending `null` for `content_mode` on an update sets `metadata_only` again.

The neighboring setting, `traces.enabled`, controls whether the destination receives traces at all. It defaults to true on create, which is why Nadia's spans arrived without extra setup. Unlike `content_mode`, `enabled` cannot be null.